Amara manages a sales operations team, and a colleague asks her what exactly Claude drafted in Outlook last week. Her current workaround is asking people for screenshots.

If her company forwards Claude for M365 activity to a custom OpenTelemetry collector, its administrators can look at tool spans, the trace records of Claude's tool calls. The `tool.input` attribute on a tool span records what Claude passed to that tool. Examples include a drafted email, a script, or the words of a web search.

Two limits matter. The recorded value extends only up to the attribute size cap, so a long input may not appear in full. A few kinds of tool call have no tool span at all. In addition, a collector delivered by an administrator-managed settings document receives only the content categories that the document selects.